Enterprise Data Controls gives an organization on Claude Platform two choices about data kept on Anthropic-managed storage, the default arrangement in which Anthropic stores encrypted copies of a workspace's prompts and responses. The first choice is a customer-managed key, meaning the data is encrypted with a key held in the organization's own key management service. The second is turning off Anthropic Human Review. Either one can turn on Access Transparency. A workspace on Anthropic-managed storage isn't on Enterprise Frontier Safeguards (EFS), the beta offering that requires the organization's own bucket.